`social-content-engine` is the natural next step that the content-strategy skill in Anthropic's Small Business plugin names once a 30-day brief is approved. Reached with "make the content," it turns the brief into the standing calendar and the posts. Two other skills are listed as nearby: "run this brief" (`canva-creator`), a one-shot campaign build from that exact brief, and "is my marketing working" (`growth-pulse`), which checks whether last month's push paid off. Claude is told to offer at most three and to skip any offer the owner already declined in the session.